**The primary thread's stream and closed subagent calls**

The primary thread's stream in a Claude Managed Agents session with async tools usually receives a copy of the error result that the server writes when it closes a subagent's call. That copy sometimes comes earlier than the event for the call itself. A client should apply two tests before it starts any call: the call has no result yet, and the thread it belongs to has not terminated. A call that fails either test should be dropped.